Auditing an OpenAI Ads account, getting a report, handling product feeds, pixels or audiences, and creating or changing campaigns, ad groups, ads and budgets all fall to one skill in a Claude marketplace plugin. OpenAI Ads are ads in ChatGPT, and the skill reaches them through Markifact. The plugin is OpenAI Ads by Markifact, and the skill for these tasks is named `openai-ads`.